"Claude and Sol the Trophy Tomato," a Code with Claude session, covers three topics from a 100-day run in which Claude tended a tomato plant. It addresses the architecture of the system, a crash that occurred on Day 30, and what the session's description calls "emergent care behavior." That last phrase is the description's own wording.